A support engineer reproduces a complaint: returning to an interrupted Zoom Contact Center session from a phone does not work. He needs to know what to verify. The Contact Center troubleshooting guide in the Zoom plugin, a partner-built Claude plugin in anthropics/knowledge-work-plugins, gives three checks for a rejoin flow that fails. He first verifies the platform URL and deep link configuration, as a scheme or host mismatch in the deep link is a likely cause. Next he verifies the admin rejoin settings; the guide counts an unconfigured rejoin URL or web relay page among the likely causes. Last, he verifies the rejoin handler wiring, bearing in mind that app lifecycle hooks or context may not be initialized. The checks span link configuration, admin settings and app code.